`skillsEnabled` is a field on remote `managedMcpServers` entries, off by default, that Claude Desktop v20.24353.0 (2027-01-05) added for third-party (3P) deployments. When it is on, Claude Opus 4.8 and models released after it can use the skills that the server offers. Administrators should turn it on only for servers that they trust, because skills can run code and the server can change them at any time.